**Some employees still land in their Claude.ai accounts**

At an architecture studio, Tomasz configured Claude Desktop to use the studio's chosen backend. A week later he finds two designers working in their Claude.ai accounts, so he emails everyone asking them to pick the other login option.

This is expected in Claude Desktop on 3P (third-party mode). With `inferenceProvider` set, which is the key that selects the inference backend, the app opens in third-party mode unless the user chose to sign in to Claude.ai at the login screen.

Either of two managed-configuration keys removes that choice and replaces the email:

- Set `deploymentMode` ("Deployment mode") to `3p`.
- Set `disableDeploymentModeChooser` ("Disable Claude.ai sign-in").

Both sit in the Capabilities category, and neither is marked as working with the Admin Console.